**Does "the user approved this" count when another agent says it?**

*I assumed that in Claude Code auto mode, if one agent tells another that I signed off on an action, that's as good as hearing it from me. Right?*

That assumption is wrong. Auto mode is one of Claude Code's permission modes, and it has a classifier that checks messages between agents. When an agent passes along a claim that you gave approval, the classifier handles the claim as untrusted input. It does not accept it as your confirmation. So in an agent team (an experimental feature, disabled by default, in which several Claude Code sessions work together under a lead), a teammate writing "the user already okayed it" supplies only a secondhand statement, not your consent.